AWS IAM with SigV4 is supported for authentication on Claude Platform on AWS, just as it was on Amazon Bedrock. A migrating team keeps the method, though the signing context changes. The SigV4 service name becomes `aws-external-anthropic`, replacing `bedrock-mantle` or `bedrock` depending on which Bedrock integration was in use. The principal also needs the STS actions `sts:GetWebIdentityToken` and `sts:TagGetWebIdentityToken`.